Priya builds a recipe app for iPhone and keeps switching windows: she asks Claude for a change, then hunts for the simulated phone to see what happened. She wants the app and the chat side by side.

The iOS Simulator pane in Claude Code Desktop does this. It is in public beta on macOS, and it displays her app running in Apple's iOS Simulator right beside the conversation, with the device screen streamed live. Priya can use it in two ways. She can sit back and watch Claude run and test the recipe app, or she can tap through the screens herself while Claude continues its work. The device in the pane is a simulated iPhone or iPad, and Xcode with the iOS platform has to be installed on her Mac to provide it.